Teams that want to switch their Claude encryption key from RSA to AES might consider adding an AES version under the same Azure Key Vault key. Don't do this. Claude's customer-managed encryption keys (CMEK) feature currently has no support for migrating an existing key to AES. Because `az keyvault key create` adds a version when given an existing key name, avoid running it with `--kty oct-HSM` and the name of your in-use RSA key.